**Keeping generated test tasks small and well shaped**

To get three compact AWS tasks from Claude, each solvable with one Python function, one JSON object or one regex and little code, a prompt can spell out those limits, explain the dataset's purpose and include a sample of the format. Claude Academy's "Building with the Claude API" course does this in the prompt inside its Python `generate_dataset()` function:

````python
prompt = """
Generate an evaluation dataset for a prompt evaluation. The dataset will be used to evaluate prompts that generate Python, JSON, or Regex specifically for AWS-related tasks. Generate an array of JSON objects, each representing task that requires Python, JSON, or a Regex to complete.

Example output:
```json
[
  {
    "task": "Description of task",
  },
  ...additional
]
```

* Focus on tasks that can be solved by writing a single Python function, a single JSON object, or a single regex
* Focus on tasks that do not require writing much code

Please generate 3 objects.
"""
````